**When may an app accept both signing algorithms?**

Only during a switch. The rest of the time, an app using the beta sign-in with Claude feature should reject ID tokens signed with anything other than its configured algorithm, even though the discovery document lists two. After a switch has taken effect, a refresh yields a token with the new algorithm no matter how early the person signed in. The switch is made in the Claude Console, which moves an app to RS256 from the default, ES256.